**Q: I'm new to evals. What are my options for scoring the outputs of my Claude-powered app?**

There are four grading methods, listed here roughly from cheapest to most expensive:

1. **Programmatic check:** code tests the output, for example by exact match or schema validation.
2. **Pairwise blind comparison:** a judge model reads two candidate outputs and picks the better one.
3. **Model-graded pointwise rubric:** a second Claude call scores one output against written criteria.
4. **Human spot-check:** a person grades a small curated subset by hand.

Choose the cheapest method that really measures what you care about. The deciding question is whether your app's output space is constrained or open-ended. Cost should not push you into a programmatic check for a property that needs judgment.